A developer who wants the Rust chatbot from the Model Context Protocol (MCP) client tutorial to talk to a local stand-in rather than Anthropic's real API can redirect it through the environment. The client builds its request address by appending `/v1/messages` to a configurable base, with trailing slashes trimmed. The environment variable that replaces the default base is `ANTHROPIC_BASE_URL`.

```rust
let base_url =
    std::env::var("ANTHROPIC_BASE_URL").unwrap_or_else(|_| ANTHROPIC_API_BASE.to_string());
// ...
.post(format!("{}/v1/messages", base_url.trim_end_matches('/')))
```